Every time Daniel asks Claude Code for a dashboard page, he pastes his startup's brand colors into the prompt, and sometimes he forgets. He wants the branding applied without repeating it.

These pages are Claude Code artifacts, live web pages published to claude.ai on Pro, Max, Ultra, Team, and Enterprise plans. To keep them on brand, Daniel should record his design tokens, the named color, typography, and spacing values that a design system reuses, where Claude can find them. The project's CLAUDE.md works, and so does a theme file in the repository:

```markdown
## Design system

- Colors: primary #1a4d8f, accent #f59e0b, surface #f8fafc
- Typography: Inter for body, JetBrains Mono for code
- Spacing: 8px scale, 6px border radius
```

That heading and layout are only an example. Claude Code accepts any clear list of colors, fonts, and spacing.